Sommeliers at a restaurant group consult a Ruby app whose tool returns long producer notes. The developer wants those notes cached for follow-up requests, and needs a loop that edits the right message and stops at the right time.

The Ruby SDK's tool runner (beta) runs each tool and appends the results itself. It offers no hook that returns them, so the loop reads the last message and sets `cache_control`, the field that enables prompt caching, before the next request goes out.

```ruby
loop do
  message = runner.next_message
  break unless message

  tool_results_message = runner.params[:messages].last

  if tool_results_message && tool_results_message[:role] == :user && tool_results_message[:content].is_a?(Array)
    tool_results_message[:content].each do |block|
      if block[:type] == :tool_result
        block[:cache_control] = {type: "ephemeral"}
      end
    end
  end

  puts message.content
  break if message.stop_reason != :tool_use
end
```

The guard checks that the message exists, has the `:user` role and holds an array. Two exits end the loop: `next_message` returns nothing, or the stop reason isn't `:tool_use`.